If voice dictation cannot be used in Claude Code's VS Code extension, or a cloud session is refused after a chat has begun, one setting can account for both. Starting with Claude Code 2.1.336, each of these follows from having `CLAUDE_CODE_DISABLE_NONESSENTIAL_TRAFFIC` set: dictation stays off for as long as the variable is set, and refusal of cloud sessions is possible. The changelog directs users to claude.ai/code to open those sessions.